The Claude Haiku 4.5 system prompt for claude.ai and the Claude apps is public. Anthropic publishes its text in the release notes area of the Claude Platform documentation, at https://platform.claude.com/docs/en/release-notes/system-prompts/overview#claude-haiku-4-5, where the `#claude-haiku-4-5` anchor marks this model's entry. The stated scope of the prompt is claude.ai and the Claude apps. Safety evaluations and deployment decisions for the model are kept in a different document, its system card.